The Yelp plugin for Claude lets users open a business's page on Yelp when they want more detail about it. According to the plugin's listing in the Claude marketplace, those business pages provide more detailed business information, reviews, hours, menus and photos. This is offered alongside the plugin's search, which returns local business results powered by Yelp.